Someone who keeps reaching the usage limit on the free Claude plan can get more room by upgrading. More usage is one benefit of doing so, and extra features are another. There are several options to compare, with details on the Plans & Pricing page (claude.com/pricing), which covers Anthropic's paid Claude subscriptions.